**Troubleshooting: a Claude Admin API credential doesn't reach what you expect**

The Admin API manages a Claude Platform organization programmatically. When access falls short, the cause is often the kind of credential or the kind of account.

*You can't create an Admin API key at all.* An individual Claude Console account is unable to create one. Set up an organization first on the Organization settings page at `platform.claude.com/settings/organization`. If your organization is on the claude.ai Team plan, the Admin API isn't offered to it. Availability covers Claude Console and Claude Enterprise organizations.

*Your key lists API keys but fails on service accounts, federation issuers or federation rules.* Those three endpoint groups take a single credential: an access token with the `org:admin` scope. Swapping an Admin API key for a personal key or service account key won't help, since none of the three key types is accepted there.

*Some Compliance API data is out of reach.* The Compliance API returns audit and activity data for the organization. A Console Admin API key gives access to only part of it, so compare the available key types when setting up that API.

*Your usual credential doesn't apply on a cloud platform.* Claude Platform on AWS and Claude Models on Google Cloud (Anthropic managed) each expect that platform's own credentials in place of the standard Admin API ones. Requests must also go to the platform's base URL, and on Google Cloud that means the organization-level base URL. Each platform exposes only a subset of the Admin API endpoints.